**Q: One of my client's positions won't resolve on the analytics platform. Can I just tell Claude to pick something similar and move on?**

Not under the portfolio-rebalance-review skill in Anthropic's Claude for Financial Advisors plugin, which bars stand-in holdings. A proxy, meaning a substitute used in place of a position that wouldn't resolve, is never supposed to be Claude's own pick. The skill addresses your exact request: being asked to choose a proxy "is not the advisor naming it." If a proxy is going to be used, you have to name it yourself. The broader rule behind this is that no portfolio is saved to the analytics platform on positions the advisor didn't supply.